`fallback_message` is an entry type in `response.usage.iterations` showing that a fallback model ran under the Claude API's beta server-side refusal fallbacks (the `fallbacks` parameter). It also covers sticky turns, which carry no `fallback` content block. Since the fallback model may refuse too, confirm that `stop_reason` is not `"refusal"`; `response.model` then gives the serving model. In the Python SDK:

```python
fallback_ran = any(
    entry.type == "fallback_message" for entry in response.usage.iterations or []
)
if fallback_ran and response.stop_reason != "refusal":
    print(f"Served by {response.model}")
```